The `ant` CLI does not read `.env`, which affects how a user authenticates in the OpenShell quickstart for Claude Managed Agents. When `ant auth status` shows no login during the host check, there are two remedies. One is to log in with the CLI, and the other is to export `ANTHROPIC_API_KEY` in the shell.

```sh
ant auth login
```